**Three places a Claude Desktop plugin marketplace can come from**

A plugin marketplace for Claude Desktop on 3P (third-party deployments) can live in a GitHub repository, at an HTTPS Git remote, or in a `marketplace.json` file served over HTTPS. The in-app configuration window calls these options "GitHub", "Git URL" and "Marketplace URL". The first needs a `repo` value written as owner/repo, where letter case doesn't matter. The other two need a `url` value. In an `allowedPluginMarketplaces` entry, the choice is recorded as `github`, `git` or `url` in the mandatory `source` field.

```json
{ "source": "url", "url": "https://plugins.example.com/marketplace.json" }
```